**Troubleshooting: HIPAA is enabled in Claude Enterprise, but Cowork is still outside the BAA**

*Symptom.* The Primary Owner has activated HIPAA compliance under "Data and privacy" and accepted Anthropic's Business Associate Agreement (BAA). Members can use Cowork and Claude Code where an Owner has turned them on, yet Cowork in Claude Desktop is not covered.

*Cause.* Enabling HIPAA for the organization is one step. Applying the HIPAA configuration to Claude Code (local mode) and Cowork (local mode) is a second step, and it also belongs to the Primary Owner.

*Resolution.* The Primary Owner applies the HIPAA configuration to both products. Cowork in Claude Desktop then becomes eligible under the BAA. So do Claude Code in the terminal, when the member signs in through Claude Enterprise, and Claude Code in the Code tab of Claude Desktop.

*Why Claude Code may already have been eligible.* Those two Claude Code surfaces have an alternative route, zero data retention (ZDR), which is limited to qualified accounts. Cowork has no such alternative, and without the HIPAA configuration it is not covered.

*What the resolution leaves uncovered.*
- Cowork in the cloud is not covered under the BAA.
- Artifacts in Cowork (local mode) or Claude Code (local mode) are not covered, even if they are accessible in the organization. Artifact eligibility applies to artifacts in chat only, and it also excludes published artifact pages.